**Annotated listing: a Claude API error switch in Go, line by line**

```go
_, err := client.Messages.New(ctx, params)  // (1)
if err != nil {                             // (2)
    var apierr *anthropic.Error             // (3)
    if errors.As(err, &apierr) {            // (4)
        switch apierr.StatusCode {          // (5)
        case 404:                           // (6)
        case 429:                           // (7)
        default:                            // (8)
            log.Println(apierr.StatusCode, apierr.RequestID)
        }
    } else {
        log.Println(err)                    // (9)
    }
}
```

**(1, 2)** The Go SDK reports failure through the returned `err`, so handling starts with the nil check.

**(3)** One declaration is enough. Whether the Claude API answered 400, 404 or 500, the SDK uses `*anthropic.Error` for it. There is no family of status-specific classes to match against.

**(4)** `errors.As` unwraps `err` and fills `apierr` when an API error is inside.

**(5)** Because the Go type is always the same, the distinguishing information sits on the value. This listing reads the numeric `StatusCode`. The method `apierr.Type()` is the other route, and it gives the API error type string, such as `"rate_limit_error"`.

**(6)** A 404 signals a bad model ID or resource. The request needs correcting.

**(7)** A 429 calls for backing off and retrying, unless it comes from a monthly spend cap, which is not retryable.

**(8)** Statuses without a case arrive here. `apierr.StatusCode` identifies the HTTP status, and `apierr.RequestID` identifies the request that failed.

**(9)** This branch runs for errors at the transport level, where `err` holds no `*anthropic.Error`.